**`anthropic-beta: experimental-claude-tag-2026-10-21`**

The header `anthropic-beta: experimental-claude-tag-2026-10-21` is the beta header sent in the example curl request for Update Bundle Credential, the Claude API endpoint that changes a credential of a Claude Tag Bundle. The example pairs it with a version header carrying the same date:

```bash
-H 'anthropic-version: 2026-10-21' \
-H 'anthropic-beta: experimental-claude-tag-2026-10-21'
```

A Bundle credential is a secret for an outside service. Claude Tag adds it to a session's requests to that service and does not give it to the session.